**Managed SSH connections in Claude Desktop: what users can change**

A managed SSH connection is one that an administrator supplies to Claude Desktop through the `sshConfigs` key. Inside the app, users have no way to edit or delete such a connection, though they are free to add connections of their own. There is one exception outside the app: if a user's own Claude Code settings contain a connection with an identical `id`, that connection takes the place of the managed one.